**Picking up yesterday's work, and switching accounts**

Carmen is a contractor with a personal Claude account and another supplied by a client. This morning she wants to continue a conversation that she left unfinished yesterday, and later she must move to the client's account. She has been pasting old notes into fresh sessions, and she cannot remember which commands exist.

Three commands, typed inside a running Claude Code session, cover these needs:

```text
/help
/resume
/login
```

`/help` lists the available commands. `/resume` continues a previous conversation, which replaces her pasted notes. `/login` switches accounts, and it is also the command to use when she needs to re-authenticate. Carmen enters each one at the Claude Code prompt that appears after she runs `claude` in a project directory.